An IT administrator at a logistics company has been asked which access groups exist in the company's Claude Enterprise tenant, and she wants a script to answer instead of clicking through screens. The Claude API's beta organization endpoints expose these as RBAC Groups, under `/v1/organizations/rbac_groups`. Two read calls cover her question:

```
GET /v1/organizations/rbac_groups
GET /v1/organizations/rbac_groups/{rbac_group_id}
```

The first, List RBAC Groups, returns the RBAC Groups in the Claude Enterprise tenant, which gives her the full inventory. The second, Get RBAC Group, retrieves a single group by ID, placed where `{rbac_group_id}` appears in the path. She uses the list call for the overview and the single-group call when a colleague asks about one particular group.